A data analyst at a shipping company lets Claude work through a folder of scripts in the desktop app, and one action is blocked partway through. She asks IT what stopped it and where that decision was made.

She was using Auto mode in Claude Desktop on 3P, which is Claude Desktop configured for a third-party inference provider, here Microsoft Foundry. In Auto mode, a safety check reviews Claude's actions and blocks the ones that it judges risky. Sessions ask the model provider to perform that review, and each request that asks for it describes the session to the provider, with details such as folder paths and a user name.

When the provider doesn't review actions, a safety check built into Claude Code, which runs Claude Desktop's sessions, does so. That built-in check ends on February 16, 2027, at 10 AM Pacific Time (18:00 UTC).